A nightly job at a bookkeeping startup summarizes invoices and charges the Claude usage to each client. A client shows as **Linked**, yet the job, which authenticates as the app's service account alone, gets `403 user_profile_not_billable`. A teammate recently turned off operator-only authentication.

In linked billing, the Claude Platform OAuth beta feature that bills Claude API requests to a customer's organization, that change means only a customer's own access token can bill them. The service account by itself is refused, even for a customer shown as **Linked**.

The remedy depends on which tokens the startup holds:

- With the client's access token on hand, the job sends the request using it. If that token has expired, the job refreshes the OAuth tokens first.
- With no refresh token stored, or when the refresh returns `invalid_grant`, the startup links the client again.